**Q: I've got an automated job that talks to a FHIR server with nobody logged in. How does it start proving who it is?**

Use SMART Backend Services, the SMART on FHIR pattern for system-to-system access without user interaction. The first step is a signed JWT assertion that the client creates itself. The Python example in `smart-auth.md`, from the `fhir-developer` skill of Anthropic's experimental Claude for Healthcare plugin, builds it like this:

```python
now = int(time.time())
claims = {
    "iss": CLIENT_ID,
    "sub": CLIENT_ID,
    "aud": TOKEN_ENDPOINT,
    "exp": now + 300,
    "jti": str(uuid.uuid4())
}
assertion = jwt.encode(claims, PRIVATE_KEY, algorithm="RS384")
```

Both `iss` and `sub` hold the client ID, `aud` is the token endpoint, `exp` is 300 seconds from now, and `jti` is a UUID. The private key signs the claims with RS384.